**Q: My ES module sometimes runs before the Zoom Video SDK script tag has finished loading. How do I make it wait?**

Poll for the SDK's global. The partner-built Zoom plugin's Video SDK web troubleshooting guide (anthropics/knowledge-work-plugins) provides `waitForSDK`, which checks every 100 ms whether `WebVideoSDK` is defined and rejects with "SDK failed to load" once the timeout, 10000 ms by default, has passed:

```javascript
function waitForSDK(timeout = 10000) {
  return new Promise((resolve, reject) => {
    if (typeof WebVideoSDK !== 'undefined') {
      resolve();
      return;
    }
    const start = Date.now();
    const check = setInterval(() => {
      if (typeof WebVideoSDK !== 'undefined') {
        clearInterval(check);
        resolve();
      } else if (Date.now() - start > timeout) {
        clearInterval(check);
        reject(new Error('SDK failed to load'));
      }
    }, 100);
  });
}

await waitForSDK();
const ZoomVideo = WebVideoSDK.default;
```